**Q: In Claude for Legal's AI governance plugin, what's the difference between the gap checker and the policy monitor? They sound alike to me.**

They start from different inputs. The AI Reg Gap Checker starts from a new AI regulation and diffs it against your current governance posture. The AI Policy Monitor starts from your saved work: it sweeps saved AIAs (AI impact assessments), triage results and vendor reviews for AI-policy drift. Both are agents in the `ai-governance-legal` plugin of Anthropic's Claude for Legal.

```
/ai-governance-legal:reg-gap-analysis
/ai-governance-legal:policy-monitor
```

The first command runs the AI Reg Gap Checker, and the second runs the AI Policy Monitor. Each produces a draft for attorney review.